Shelf labels at a neighborhood bookshop fit 60 characters, and a blurb under 20 looks empty. The shop's PHP label printer gets blurbs from Claude, and its developer assumes that declaring a length limit stops the API from ever producing longer text.

The limit can be declared, but it is enforced elsewhere. In the Claude PHP SDK, structured outputs models (classes that define the response schema) take `minLength` and `maxLength` through the `#[Constrained]` attribute:

```php
#[Constrained(description: 'Shelf blurb', minLength: 20, maxLength: 60)]
public string $blurb;
```

Both are SDK-validated constraints. The SDK removes them from the schema that it sends and adds them to the field's description, so Claude sees them only as text. When the response comes back, the SDK checks the string against both bounds. The API enforces neither one. The `description` argument is different, because it is sent in the schema.